**Q: My Claude prompt works on the three examples I tried, but I have no idea how it does on everything else. What does Anthropic's Evaluation tool actually give me?**

The Evaluation tool for prompts addresses that gap. As described in the evaluation of the Claude Cookbook's retrieval augmented generation guide, published July 2, 2024, it helped developers in four ways: finding edge cases where a prompt performs poorly, rating individual results to judge how well the prompt did, checking that performance stays consistent across different inputs, and reviewing results to spot patterns worth fixing. The stated goal was more robust and reliable AI applications. A generated answer in that run also mentioned that the tool was in beta. This description dates from mid-2024.